`privacy` is a built-in Claude Code mod, one of the plugins shipped inside Claude Code. It refuses a shell, file, web fetch or MCP call when that call holds the signed-in account's email address or git's email address beside a word that declares who is calling. The refusal comes with no prompt, and its purpose is to keep the address from going out as a client's identity. The mod also refuses a `user`-tier plugin's own call to `$.session.identity()`.